If the request wrapped by an MCP task breaks while running, a requestor learns of it by checking the task's state. Polling with `tasks/get` succeeds at the JSON-RPC level, and the returned `result` shows `"status": "failed"`, along with a description that SHOULD be present in the `error` field:

```json
{"taskId": "786512e2-9e0d-44bd-8f29-789f320fe840", "status": "failed", "keepAlive": 30000, "error": "Tool execution failed: API rate limit exceeded"}
```

SEP-1686, the Model Context Protocol Tasks proposal (created 2025-10-20, recording the experimental feature in the `2025-11-25` specification), calls this a task execution error. An exception covers request types that report errors themselves, such as `tools/call` returning `isError: true`, whose tasks should still complete.